**Run it or review it: sorting incoming tool calls**

Tool calls on the event stream of an async tools session in Claude Managed Agents (beta) can ask two things of a client. Some want a decision: any `agent.tool_use`, `agent.mcp_tool_use` or `agent.custom_tool_use` event with `evaluated_permission` equal to `ask`. Others want output: an `agent.custom_tool_use` call that is allowed. The client begins the review or starts the tool without pausing its stream reader. A decision goes back as `user.tool_confirmation`, and a finished tool's output goes back as `user.custom_tool_result`.